Logging for Claude in Microsoft Foundry relies on Azure's logging services, which you configure inside your own Azure subscription. Enabling it does not give Microsoft or Anthropic access to your content beyond what billing and service operation require. Anthropic recommends logging activity on at least a 30-day rolling basis, so that you can understand usage patterns and investigate potential issues.